When the API no longer accepts an `anthropic-beta` header value configured on a Terraform-managed credential vault, the fix has two parts: correct the list of values, then run `terraform apply -refresh=false`. An edit confined to that list results in an in-place update of the resource. The list in question is the `betas` argument of `anthropic_beta_vault` in the public beta Anthropic Terraform provider.